# How to check Team and Enterprise settings when members can't find an MCP App on the Artifacts page

On Claude's Team and Enterprise plans, organization settings can keep an MCP App off a member's **Artifacts** page (claude.ai/artifacts). Apps get onto that page through a global entry point, which is a mark that a developer puts on one of a remote connector's tools so that people can open the app without asking Claude.

**1. Look at the member's message box.** Entry points show only for accounts that have the unified Claude experience, in which chat and Cowork are combined. When the message box offers **Chat** or **Cowork** as a choice, the account isn't on the unified experience.

**2. Have an Owner or Primary Owner review the setting.** On Team and Enterprise plans, those roles control the unified experience. The setting is called **Chat and Cowork unified**, and it is in **Organization settings > Capabilities** at claude.ai/admin-settings/capabilities.

**3. Check what the organization has blocked.** The app is not listed if the organization has set the connector to **Blocked**. The same happens if it has set only the marked tool to **Blocked**, so review both.

**4. Don't treat Needs approval as the cause.** The two permissions have different effects on listing. **Blocked** keeps the app off the page, while Claude can still list an app whose tool is set to **Needs approval**. That permission can affect a later moment instead: Claude can ask the user for approval before the app's view opens.

These steps cover the unified experience and tool permissions. The marked tool's `_meta`, the type of connector, the member's own connector settings and the organization's access to entry points are separate conditions.